**I'm new to running this. Users in Auto mode report "Model isn’t available", others "Server error" after a long wait, but new Manual sessions in Code work. How do these map to HTTP statuses?**

In Claude Desktop on third-party (3P), these appear when your LLM gateway, or the provider behind it, rejects requests that ask for the provider's Auto mode review.

A `404` makes Code show `Model isn’t available`, while a task shows `This model isn’t available`.

A `500` that carries a `request-id` header explains the wait: the session retries for about three minutes. Code then shows `Server error`, and a task shows `Claude is temporarily unavailable. Try again in a moment.`

None of these texts name Auto mode or **Server-side Auto mode checks**, even though the review requests are the cause.